**Q: Does the Atlassian MCP plugin come with any ready-made slash commands, or is it all free-form prompting?**

It comes with skills, each named with a leading slash, alongside natural language prompts. The Claude marketplace listing for Atlassian MCP, the plugin that connects Claude Code to Atlassian Cloud products, says its available skills include these five:

```
/capture-tasks-from-meeting-notes
/spec-to-backlog
/generate-status-report
/search-company-knowledge
/triage-issue
```

In that order, they extract action items and create assigned Jira tickets, convert Confluence specs into structured Jira backlogs, create and publish project updates, query your internal documentation, and categorize and prioritize issues.